**What goes in the host, the path and the body of a raw Bedrock call**

When you assemble an HTTP request to Claude on Amazon Bedrock yourself, each value has its own place:

* Region: part of the host name, as in `bedrock-runtime.us-west-2.amazonaws.com`
* Model: an inference profile ID between `/model/` and `/invoke`
* Format: a `content-type: application/json` header
* JSON body: `max_tokens`, `messages` and `"anthropic_version": "bedrock-2023-05-31"`

Put together for Claude Opus 5.6, which you can call once its data retention requirement is met, the address on the `bedrock-runtime` endpoint reads:

```text
https://bedrock-runtime.us-west-2.amazonaws.com/model/global.anthropic.claude-opus-5-6/invoke
```